**Q: I assume that if one of my connected apps goes down, the whole "Ask Your Org" search fails. Right?**

No, one failed connector doesn't stop the search. A connector is the link between Claude and an app such as Slack or Microsoft 365. When one fails in Claude's enterprise search project, which is available on Team and Enterprise plans, the project searches the remaining connected tools, and you see a notice about the connector that failed.

To get the missing tool back, try reconnecting it through Settings > Connectors. If the problem persists after that, contact an Owner of your organization.